At the end of the season, a store owner wants to clear leftover blankets for less than they cost her. She asks why lowering the regular price was rejected, and whether the sale is possible at all.

The merchant agent in Anthropic's commerce-agents repository treats the two writes differently. A price update below the floor, the item's minimum price, is refused. A promotion that takes an item below its floor is staged instead, with a note naming the item and the floor. The reason is that a clearance below cost is a decision the operator may make knowingly. Like every merchant write, it stays staged until a person approves it. For the note to appear, the backend developer passes each target's `PricingContext` as `pricing=` when staging, so the ledger can write it.